Customers of a aquarium-maintenance service see a line reading "Next water-quality digest:" followed by a date. The developer computes that date with a home-made cron parser, and it has disagreed with the real run more than once.

The parser is unnecessary. The digest runs as a deployment in Claude Managed Agents, meaning a resource that fires agent sessions on a cron schedule. The response to CreateDeployment includes `schedule.upcoming_runs_at`, which holds the next fire times. The developer can read that field and show it directly.

Two other fields arrive in the same response: `status` and `paused_reason`. They belong on the same screen, since deployments can be paused and unpaused.

In the Python and TypeScript SDKs the call is `client.beta.deployments.create`. Managed Agents is in beta, and the SDK sets `anthropic-beta: managed-agents-2026-04-01` on that call.